A spend ceiling for a Claude Managed Agents session has to be in place when the session is created, and removing it by setting `budget` to `null` cannot be reversed. The beta Update Session endpoint, `POST /v1/sessions/{session_id}`, can replace an existing budget but not introduce one. If a session started with no budget and an update tries to set one, the request fails with the reason `budget_create_only`.